A telescope-scheduling assistant prints a short note for astronomers after each catalogue or forecast lookup. It was tested on the Claude API with Claude Mythos 5.1, and the observatory now wants it on Claude Platform on AWS.

Those notes are progress updates, the remarks that Claude writes between tool calls, and the model has to change before the move. Claude Platform on AWS lists no Mythos model for this beta: neither Claude Mythos 5.2 nor Claude Mythos 5.1. Through the Messages API, it covers seven others: Claude Fable 5.2, Claude Fable 5.1, Claude Fable 5, Claude Opus 5.6, Claude Opus 5.5, Claude Sonnet 5.6 and Claude Sonnet 5.5.

The developer picks one of the seven, such as Claude Fable 5.1, keeps `thinking.display` at `"updates"`, and continues to send the beta `thinking-display-updates-2026-08-18` with each request.